An engineer on a warehouse reporting service saves half-finished reports from `claude-haiku-5-5`, edits the request settings, and tries to pick the work up the next day. The attempts come back as 400 errors. The service uses Resumable Messages on the Claude API, a beta feature (header `resumption-2026-10-08`) in which a resumption token continues an unfinished turn.

Resumable Messages has request rules and limits covering which fields can change in a resuming request, the token's lifetime and size, and the stops that come with no token.

The code in `error.details.error_code` shows which rule was hit. `resumption_request_changed` means a field, beta header, user profile, or block differs from what the token allows, or `max_tokens` is too low; correct it and send the same token. `resumption_token_unusable` can mean the token expired. Without a usable token, the options are retrying with an earlier unexpired token, starting again, or asking Claude to continue.